A car-repair diagnostics assistant is being trialed on five Opus versions side by side, and the developer has begun building a separate price lookup for each.

One entry covers them all. Claude Opus 5, Claude Opus 4.8, Claude Opus 4.7, Claude Opus 4.6 and Claude Opus 4.5 share identical rates per million tokens (MTok), in USD. Base input is $5 / MTok and output is $25 / MTok. Writing a prompt prefix to the prompt cache costs $6.25 / MTok for the 5-minute cache and $10 / MTok for the 1-hour cache. Cache hits and refreshes, meaning reads of that prefix, cost $0.50 / MTok.

The trial should still record token counts per version, since Claude 4.7 and later models use a newer tokenizer that produces approximately 30% more tokens for the same text. Claude Opus 5.5 and Claude Opus 5.6 need their own entry, because their rates are lower.